# Decision guide: which Claude Managed Agents resource holds a setting?

Claude Managed Agents has three resources, created in the Python SDK under `client.beta`. Agents and environments are built once and shared by many sessions, and a session is one self-contained run that joins the two and emits an event stream.

| You want to set | Resource |
|---|---|
| Model, system prompt, tools | Agent |
| Packages, networking | Environment |
| Files for a particular run | Session |

**Should the agent run shell commands, edit files or search?** That is a tools choice on the agent. The built-in toolset `agent_toolset_20260401` contains bash, read, write, edit, glob, grep, web_fetch and web_search.

**Should those tools run without a confirmation step?** Set the toolset's `permission_policy` to `always_allow`, and the agent uses them with no round trip for approval:

```python
tools = [
    {
        "type": "agent_toolset_20260401",
        "default_config": {
            "enabled": True,
            "permission_policy": {"type": "always_allow"},
        },
    }
]
```

**Does the task work without network access?** If so, lock it down on the environment, which is the container template. `networking: limited` blocks arbitrary outbound traffic, and `type: cloud` places the container in Anthropic's hosted sandbox:

```python
env = client.beta.environments.create(
    name="cookbook-iterate-env",
    config={"type": "cloud", "networking": {"type": "limited"}},
)
```

**Does the agent need data at the start?** Use the `resources` parameter of `client.beta.sessions.create`, which fills the container before the agent starts. For a few files, list entries such as `{"type": "file", "file_id": calc_file.id, "mount_path": "calc.py"}`, where `calc_file` comes from a Files API upload. For a whole codebase, the same parameter can clone a GitHub repo.

A team that debugs many small packages would therefore keep one agent and one environment, and create a new session with different `resources` for each package.